**Would a longer backoff get a nightly job past any Claude API 429? I'm thinking of simply waiting more between attempts.**

That works for some 429s and fails for one in particular. When your organization reaches the monthly spend cap of its usage tier, the Claude API returns a 429 `rate_limit_error` with no `retry-after` header, and requests keep failing until access resumes. More attempts or longer pauses don't clear it.

Have the job separate the two cases before it sleeps. The error code on the response distinguishes the spend-cap 429 from an ordinary rate-limit 429. For a rate limit, wait as long as `retry-after` says when the header is present, otherwise back off, and keep a retry limit. For the spend cap, stop retrying, since each new attempt fails the same way.